Fatima is rolling out Claude to 400 sales reps' mailboxes through her company's LLM gateway, and she wants to avoid each rep facing a permission prompt on first use. She assumed the gateway credentials would cover mail access.

They don't, because Claude for Outlook reads mail and calendar data through Microsoft Graph. Whichever platform serves the model, Graph access requires a one-time, tenant-wide consent grant from a Global Administrator or a Cloud Application Administrator. Fatima should have someone in one of those roles complete the Microsoft Graph admin consent step before deployment, which keeps users from being prompted individually. The consent covers `Mail.ReadWrite`, `Calendars.Read`, `User.Read`, and `offline_access`. The resulting Graph token stays in the user's Outlook client and is never sent to the gateway or to Anthropic.